**Decision guide: `user.define_outcome` or `user.message` in Claude Managed Agents**

A Claude Managed Agents session (beta) can be kicked off in two ways. `user.message` is a plain conversational turn. `user.define_outcome` supplies a task and a rubric, and the harness grades and revises the work against that rubric. The choice depends on what the session is for.

| The session's job | Kick off with |
|---|---|
| One deliverable: an artifact, a report, a PR, a dataset | `user.define_outcome` |
| Open conversation | `user.message` |
| Answering a stream of questions or requests (Q&A, support, a solver) | `user.message` |
| A request from such a stream that becomes its own deliverable, such as a PR per issue | An outcome in that request's session |
| A reply or short answer from such a stream | `user.message`, no outcome |
| Changing records in outside systems (filing, escalating, closing tickets) | `user.message` |
| Producing an artifact and then emailing or posting it | `user.define_outcome` |
| Changing records and also producing an artifact | `user.define_outcome` |

Two rows invite mistakes. First, the importance of accuracy does not move a question-answering agent into the outcome category. Such an agent gets no outcome per answer, and it also gets no checker agents and no client-side re-check loop, however much correctness matters.

Second, touching an outside system does not by itself rule out an outcome. The record-changing rows apply to scheduled runs as well as ordinary sessions, and the test is whether an artifact is produced. A run that only closes tickets uses `user.message`. A run that builds a report keeps its outcome even though it emails the result, and when a run does both kinds of work the artifact decides.